Turning everyday product usage into systematic model improvement requires a designed feedback loop, and that loop depends on knowing which user behaviors carry the most signal. Finding those patterns starts with an audit of the interaction data a startup has already gathered. In its chapter on the Scale stage, Anthropic's Founder's Playbook says Claude can help with all three tasks: the audit, the pattern finding and the design of the loop.